A solutions architect is drawing a system diagram for a new product-description generator at an online bookshop. She has boxes for the web app and the database, but she needs to know where to draw the model: where the prompts go, where the processing happens, and where the answers come from.

If the shop uses Claude on Amazon Bedrock, the Claude API option in which AWS fully manages the models, all three belong in one place. Anthropic states that inputs, outputs, and inference run inside the AWS security boundary that the customer controls. Inputs are what the app sends, outputs are what Claude returns, and inference is the model's processing between them. Anthropic says this arrangement supports international data locality. On her diagram, the model box sits inside the shop's AWS boundary.